**Q: I cloned anthropics/claude-cookbooks and opened `capabilities/contextual-embeddings`. I assume the evaluation instructions are in the tutorial notebook, right?**

The directory's README points elsewhere: evaluation instructions for the "Retrieval Augmented Generation with Contextual Embeddings" guide are in `evaluation/README.md`. The `capabilities/contextual-embeddings` directory of Anthropic's claude-cookbooks repository has three listed parts:

- `guide.ipynb` is the main tutorial notebook, which teaches how to improve retrieval-augmented generation (RAG) by adding relevant context to each chunk before embedding.
- `data/` holds the data files used for examples and testing.
- `evaluation/` holds the evaluation scripts, which use Promptfoo.

Open `guide.ipynb` for the tutorial itself, and read `evaluation/README.md` when you want to run the Promptfoo evaluation scripts.